Zero data retention on the Claude API is not absolute. An organization can have legacy zero data retention (Legacy ZDR) enabled and use only eligible features, and two categories still lie beyond the arrangement. They are governed by what Anthropic terms retention regardless of arrangement, and HIPAA readiness does not cover them either. The two categories are flagged content and legal holds.